A plant manager wants to price a marginal job for a customer he hopes to win more work from, although the automated advice says to pass on it. He asks his estimator whether that advice blocks the costing.

It does not. In the Claude for Manufacturing plugin, the customer-inquiry-intake skill produces a bid/no-bid recommendation that the estimator confirms, and this confirmation is Chain 1's second gate. `quote-build`, the skill that does hours and costing, proceeds on a `no_bid` if the estimator says to, because the result is a recommendation and not a verdict.

The gate's position is deliberate. It sits after the questions to the customer rather than at the very front, since a sound call often needs those questions already in flight. It still comes ahead of every costing step, so the estimator's decision is made before any pricing work starts.